**`toolChoice` in MCP sampling**

`CreateMessageRequest.params.toolChoice` controls the model's ability to use tools in a Model Context Protocol (MCP) sampling request. With `{mode: "auto"}`, the default, the model decides whether to use tools. With `{mode: "required"}` it MUST use at least one tool before completing, and with `{mode: "none"}` it MUST NOT use any.

```json
"toolChoice": {
  "mode": "auto"
}
```

Sampling, where a server requests LLM output through the client, is deprecated as of protocol version 2026-07-28. New implementations SHOULD NOT adopt it, and existing ones SHOULD migrate to LLM provider APIs.